**Q: I muted Claude in a thread yesterday and now have a new question for it. Do I have to unmute first? And would checking its status undo the mute?**

There's no need to unmute first. In Claude Tag, @-mentioning Claude with a request in a muted thread unmutes that thread, so you can simply ask. If you'd like to lift the mute without asking anything yet, send this in the thread:

```text
@Claude !unmute
```

A status check behaves differently. `@Claude !status`, which reports privately whether Claude is still working, leaves the thread muted. Unmuting calls for the same access you'd need to message Claude in that thread.